`created_at`, `expires_at` and `archived_at` are the three timestamps on the `anthropic_beta_tunnel_certificate` data source in the Anthropic Terraform provider. Each is a read-only RFC 3339 datetime string. `created_at` indicates when the certificate was registered. `expires_at` indicates when it expires, and is `null` if it does not expire. `archived_at` indicates when it was archived, and is null if the certificate is still in the trusted set.